**Giving MCP servers more time at blocking startup in Claude Code**

During blocking startup in a non-interactive session, Claude Code allows the MCP (Model Context Protocol) connection batch 5000 milliseconds by default before it takes its snapshot of the tool list. This period is relevant for servers marked `alwaysLoad: true`, and whenever `MCP_CONNECTION_NONBLOCKING` is `0`. A different duration, also expressed in milliseconds, goes in the environment variable `MCP_CONNECT_TIMEOUT_MS`.